# Questions and answers: what Claude Code hooks can and can't control

Hooks are user-defined commands that Claude Code runs at lifecycle events. They respond with an exit code and, optionally, output.

**Does exit code 2 always stop the action?**
No. It blocks on events that can be blocked. `SessionStart` is one of the events that can't be: there, exit 2 shows stderr to the user and execution continues.

**Who reads the reason that a blocking hook writes to stderr?**
That varies by event. Claude may receive it as feedback and adjust, the user may see it, or no message appears at all, which is the case for `ConfigChange` and `Elicitation`.

**Can ordinary stdout reach Claude?**
It does when a `UserPromptSubmit`, `UserPromptExpansion`, `SessionStart` or `PostModelSwitch` hook exits 0. Claude Code then adds the stdout that it treats as plain text to Claude's context.

**Does `permissionDecision: "allow"` from a `PreToolUse` hook override permission rules?**
It only skips the interactive permission prompt. Deny and ask rules, including enterprise managed deny lists, keep applying. So do prompts for network path reads, for MCP tools marked `requiresUserInteraction`, for tools that an Agent SDK app marks `always_ask` (unless the permission mode approves the call), and for connector tools that the organization set to `ask` in sessions where that setting reaches Claude Code.

**Can a hook stop a model change?**
A `PreModelSwitch` hook can, using the same `permissionDecision` field. `"deny"` cancels the switch and `"allow"` permits it. `"ask"` requests confirmation only for `/model` in an interactive session and counts as a refusal anywhere else.